Amara builds internal tooling and wants to hand an agent session her own set of tools. She also wonders why the Cloudflare example manages heartbeats by hand when the SDK has a helper that does it.

The Cloudflare Worker demo in anthropics/claude-quickstarts (`managed-agents/self-hosted-sandboxes/cloudflare-worker/`) is the library-usage reference for the lower-level `SessionToolRunner`. With that runner, the developer passes their own tools, and their own code owns two duties for each claimed work item: the heartbeat and the force-stop. The higher-level `EnvironmentWorker` composes all of that automatically. It cannot be used here, though, because it pulls in the `agent-toolset/node` module, which is Node-only, and a Cloudflare Workers isolate cannot run it. Amara can study `src/runner.ts` for the heartbeat and force-stop code and `src/tools.ts` for how custom tools are defined.